Screenshots of settings pages are how a property-management group currently compares its Claude Enterprise organizations. A developer there wants a script to fetch the configuration that is actually in force, the status of security controls, and who signed off on them.

The Compliance API provides this to a Compliance Access Key (`sk-ant-api01-...`) with `read:compliance_org_data`. That scope reads the effective settings in force for organizations under the parent organization. It also reads an organization's Security posture: the current results of most of its security controls, with the attestations that the response shows.

The "who" needs a second scope. The user ID of the person who made an attestation, where the endpoint returns it, is readable only when the key holds `read:compliance_user_data` together with `read:compliance_org_data`. Decide before creating the key, since scopes are immutable and the user-data scope also exposes chats, files and transcripts.